**What's `claude_plugin_archive_accessed` in the Claude compliance feed? It sounds like it might be about archiving a plugin.**

The "archive" here is a downloadable package, not a retired plugin. In the Claude Compliance API, `claude_plugin_archive_accessed` records that a version archive of a member-owned plugin was downloaded. That archive contains the owning member's own files.

It is a different type from `claude_plugin_downloaded`, which concerns the plugin version a member was served being downloaded to install or update the plugin in one of their Claude apps. To list the member-owned archive downloads:

```
GET /v1/compliance/activities?activity_types[]=claude_plugin_archive_accessed
```